`UserListParams.builder().limit(10).build()` creates the parameter object for the member list of the Claude Admin API in the Java SDK. It illustrates the general rule for Java: Admin API parameters are made with builders, and the builder classes come from `com.anthropic.models.beta.organization.*`. The Admin API manages an Anthropic organization and is part of Java SDK releases from August 26, 2026 on. The built object goes to `list`:

```java
client.beta().organization().users().list(UserListParams.builder().limit(10).build());
```